A device policy that should list no content for Cowork monitoring needs the value `[]`, two characters meaning an empty list, and not an empty string, which Claude Desktop treats the same as an unset key. The key in question is `otlpContentCapture`, which controls content in OpenTelemetry events on Team and Enterprise plans. It reaches users' machines through a device management tool, at the operating system's managed configuration location, and Claude Desktop has to restart before the value applies.